A backend developer runs a chat feature on the Claude API, and both the operating bill and the response times bother her. She looks for a company that improved the two together. Smartsheet did so with prompt caching across its Claude API integration. The company reported that caching reduced operational costs by 60% and improved response latency by 20%. It also gave cache hit rates, which show how often the cache was used: 70% overall and 90% on follow-up queries. The higher rate belongs specifically to follow-ups, so she should not read 90% as the average. These numbers describe Smartsheet's integration as reported in Anthropic's case study of the company.